# How to build an `InputRequiredResult` on an MCP server

Under the Multi Round-Trip Requests (MRTR) pattern of the MCP 2026-07-28 specification, a server asks the client for more information by returning an `InputRequiredResult`. These steps produce a valid one.

**1. Check the incoming method.** Return this result only for `tools/call`, `resources/read` or `prompts/get`. Any other method is off limits.

**2. Check the client's declared capabilities.** Ask only for what the client says it supports. A client that has not declared `elicitation` MUST NOT be sent any `elicitation/create` request.

**3. Fill in `inputRequests`.** This optional map holds the requests the client should fulfill. You assign the keys, and each MUST be unique within the scope of the request. Every value MUST be an `ElicitRequest`, a `CreateMessageRequest` or a `ListRootsRequest`.

**4. Make sure the result is not empty.** Both `inputRequests` and `requestState` (a string of server context that the client returns on retry) are optional on their own, but at least one MUST be present.

```json
{
  "jsonrpc": "2.0",
  "id": 1,
  "result": {
    "resultType": "input_required",
    "inputRequests": {
      "github_login": {
        "method": "elicitation/create",
        "params": {
          "mode": "form",
          "message": "Please provide your GitHub username",
          "requestedSchema": {
            "type": "object",
            "properties": { "name": { "type": "string" } },
            "required": ["name"]
          }
        }
      }
    }
  }
}
```

This example is valid without `requestState` because it carries `inputRequests`.

**5. Do not count on a retry.** A server MUST NOT assume that the client will supply the inputs or send the request again. If a retry does arrive and you still lack what you need, you MAY return another `InputRequiredResult`, and keep doing so across several attempts at the same request.